An auction-catalog startup has four new colleagues to invite to its Claude Console organization. A copywriter will only try prompts, an intern will code with Claude Code, a backend engineer will create API keys, and a bookkeeper will look after payment. The CTO wants each to get just enough access.

The Console organization roles line up with these jobs, because each middle role adds one permission to Playground access:

| Person | Role | Permissions |
| --- | --- | --- |
| Copywriter | `user` | Playground |
| Intern | `claude_code_user` | Playground + Claude Code |
| Engineer | `developer` | Playground + manage API keys |
| Bookkeeper | `billing` | Playground + manage billing |

The CTO holds `admin`, which has everything above plus managing users. The three middle roles don't build on one another: `billing`, for example, doesn't include managing API keys. These roles apply to Claude Console organizations, while Claude Enterprise organizations have a different set.